**Creating a Skill on Google Cloud (Anthropic managed)**

Isabela handles data tooling for a weather-analytics company whose projects all live on Google's cloud. She wants to upload forecast-summary instructions for Claude and is unsure where her project and workspace go in the request, and what to use as a credential.

On Google Cloud (Anthropic managed), a Skill (files in one top-level directory with SKILL.md at its root) is created with a multipart POST to `claude.googleapis.com`:

```bash
curl https://claude.googleapis.com/v1/projects/$ANTHROPIC_GOOGLE_CLOUD_PROJECT/locations/global/workspaces/$ANTHROPIC_GOOGLE_CLOUD_WORKSPACE_ID/invoke/v1/skills \
    -H 'Content-Type: multipart/form-data' \
    -H 'anthropic-version: 2026-10-21' \
    -H "Authorization: Bearer $(gcloud auth application-default print-access-token)" \
    -F 'files[]=@/path/to/file'
```

The project and the workspace ID are both part of the URL path, the location segment is `global`, and the path ends in `/invoke/v1/skills`. The bearer token is the output of `gcloud auth application-default print-access-token`. Isabela sets the two environment variables and replaces the file path with her own.